**When someone clicks an action button in the email-agent demo, should my frontend send back the template ID and all the params?**

It sends neither. In the Actions Specification (v2) of the email-agent demo in the claude-agent-sdk-demos repository, the execution request from client to server holds a message type and two identifiers:

```typescript
{
  type: "execute_action",
  instanceId: "act_abc123",
  sessionId: "session_xyz"
}
```

`instanceId` names the action instance, which is the pre-filled, one-click operation that the chat agent created earlier in the conversation. `sessionId` names the session it belongs to. The template reference and the parameters already live on the instance, and the backend looks the instance up before loading its template and calling the handler.